The example SKILL.md on Anthropic's Agent Skills page shows how a skill's instruction file can be laid out. It opens with a header block between two `---` lines. The block has three fields: `name`, `description` (what the skill is and when Claude should use it) and `license`. Three Markdown sections follow. The outline below shortens the description to its first sentence and omits the section bodies.

```markdown
---
name: internal-comms
description: A set of resources to help me write all kinds of internal communications, using the formats that my company likes to use.
license: Complete terms in LICENSE.txt
---
## When to use this skill
## How to use this skill
## Keywords
```